A gardening app uses Claude to identify plant problems from written descriptions. Its developer ran the same small eval twice with no code change, and some cases flipped between pass and fail. Her spreadsheet has room for only one verdict per case.

Model outputs vary from run to run, and the `/claude-api hillclimb` workflow in Claude's `claude-api` skill addresses this with reps per prompt, which means repeating each eval prompt. Repetition tightens the score estimate. It is especially worthwhile on a small set like hers, or whenever the budget has room. The workflow offers the option and lets the user pick the count, with no silent default in either direction. If she chooses more than one rep, results are recorded as "k of N reps passed", for example "2 of 3 reps passed", in place of a single pass/fail.